Step one of the lead-finder skill's Ideal Customer Profile method, in Anthropic's Small Business plugin, is to pull every customer with revenue attached. From QuickBooks it takes customer name, total revenue, first invoice date and average days to pay. From HubSpot it takes industry, size, source and deal cycle length. When the owner uploads a CSV, it takes whatever columns exist. The profile built from this data describes the business's best customers.